A ski resort's booking platform already collects the public keys of all its services on one shared host. The engineer adding agents wants their verification keys there too, although the address that identifies the token issuer is a different one.

Self-hosted Claude Managed Agents handles this with `agent_identity.jwks_uri` (environment variable `CMA_AGENT_IDENTITY__JWKS_URI`). It is the URL that the issuer's discovery document gives for the key set, meaning the public keys for agent tokens. The default is `<issuer>/.well-known/jwks.json`, and the setting should be changed only when the key set is hosted somewhere other than under the issuer URL, as it is here.

Two follow-up jobs come with it. The engineer gives the same URL to `export-issuer`. After each key change, the key set must be updated at every URL that serves the keys, including any copy still under the issuer URL.